**When listing Message Batches, `has_more` always means there are older batches left, right?**

Not always. In the Claude API's List Message Batches response (`GET /v1/messages/batches`), the `has_more` boolean indicates whether there are more results in the requested page direction, so its meaning follows the cursor you sent.

If you page forward with the `after_id` query parameter, `has_more` reports on results further along the list, which is ordered with the most recently created batches first. If you page backward with `before_id`, it reports on results earlier in the list. A paging loop can keep requesting pages while `has_more` is `true` and stop once it is `false`.